**A separate 10% charge for Anthropic's Japanese customers**

A Japanese customer who notices a separate 10% tax on Anthropic services from April 1, 2026 onwards is looking at the consumption tax known as JCT. Japanese consumption tax law is the basis for this charge, and Anthropic collects it to follow that law. It covers services provided to Japanese customers, and its full name is Japanese consumption tax.